A high school teacher on Claude Pro plans to leave her quiz-generating script idle for three months and save up her monthly allowance for one large run before exams. She calculates that she will have $60 by then.

The calculation doesn't hold. Her Python script uses the Claude Agent SDK and draws on the monthly Agent SDK credit, available on eligible Pro, Max, Team, and Enterprise plans starting June 15, 2026. The credit resets at the start of each billing cycle, and unused credit doesn't roll over to the next one. On Pro she has $20 in any given cycle, however little she spent earlier. Spreading the work over several cycles uses each month's credit. A single run that goes past $20 continues only if she has enabled usage credits, which are charged at standard API rates.